**Decision guide: changing a Claude Managed Agent after its first run**

According to the design notes in cma-primitives.md, from the anthropics/launch-your-agent repository, a working Claude Managed Agents setup takes four steps: define an agent, set up an environment, start a session, and send `user.define_outcome`. The agent is a reusable, versioned configuration, the environment is where sessions run, and a session is one running instance that holds conversation history and sandbox state. The notes want the launch-your-agent skill to show these steps openly, because a technical founder can use curl, the SDK or the `ant` CLI without an intermediary. What comes next depends on what needs to change.

**Is the grading too loose?** Sharpen the outcome rubric, which holds the criteria for grading the work. Edit it and kick off again. The agent keeps its current version.

**Are the instructions or capabilities wrong?** Change the prompt or the tools. Either change is an agent update, and it produces a new agent version.

**Should a system-level message reach a session already under way?** The `system.message` event is the candidate, but mid-session it works only on a short list of newer models. Confirm that the agent's model is on that list in the live docs before depending on it.

**Should earlier work continue instead of starting over?** Look at the age of the session's sandbox. A session can resume from its checkpoint until the sandbox is 30 days old, counted from sandbox creation.

The notes summarize iteration on the platform as "cheap & version-safe".